Say the body of an Agent Skill's main file has reached 700 lines. That is past the 500-line mark recommended for optimal performance, so the author should break the content into separate files and leave pointers to them in `SKILL.md`. Those pointers should go only one level deep. With this layout, Claude loads the main file when the Skill is relevant and opens an additional file only as needed, while the rest wait on the filesystem at no context cost. The name for this arrangement is progressive disclosure.